**`scan_pending` on Update Plugin**

`scan_pending` is the `error_code` that Update Plugin (`POST /v1/organizations/plugins/{plugin_id}`, Claude Enterprise Plugins API) returns with HTTP 409 when the organization has content scanning enabled and the requested version's `content_scan.status` is `processing`. The scan has not finished, so the request can be sent again once it does. A different case arises when the scan outcome cannot be read at that moment: the request then fails with a 503, which is retryable.